**Cloned the Claude Agent SDK for Python repo, and the example session store tests all skip. What am I missing?**

Most likely the optional `[examples]` dependency group. These tests use `importorskip`, so they skip when the group isn't installed, which leaves default CI unaffected. Install it and run the three files:

```bash
pip install -e '.[dev,examples]'
pytest tests/test_example_s3_session_store.py \
       tests/test_example_redis_session_store.py \
       tests/test_example_postgres_session_store.py -v
```

S3 and Redis have in-process mocks, `moto` and `fakeredis` respectively. Postgres has no mock and is live-only. The live end-to-end suites for all three backends also skip unless the corresponding `SESSION_STORE_*` environment variables are set, so some skips are expected even after the install.